When a purchasing engineer hands over a comparison spreadsheet, the importance percentages he assigned to cost, lead time, mass and serviceability add up to 94. He assumes the numbers will simply be stretched to fit. In the Claude for Manufacturing plugin, the trade-study-report skill says otherwise: criterion weights must sum to 100, and where they don't, Claude is told to report it, stop, show the total and ask. It does not normalize silently. The skill's reasoning is that weights totaling 94 or 108 are either a typo or an intentional statement that something was left out, so rescaling to 100 would pick an answer to a question nobody asked. Claude therefore shows him the total of 94 and asks, before any weighted total is computed, whether a weight was mistyped or a criterion is missing.